An engineering manager named Tomás keeps a spreadsheet of ceilings on how much his organization may spend on Claude. While building an internal tool to replace it, he needs to know what a single cap looks like in Anthropic's data model.

In the Claude API's beta organization endpoints, that concept is the spend limit, represented by the `BetaSpendLimit` object. A spend limit is a configured cap on metered spend, and each one covers one scope and one period. In the example response of Get Spend Limit (`GET /v1/organizations/spend_limits/{spend_limit_id}`), the scope is a particular user and the period is `"daily"`. Tomás can therefore model each row of his tool as one scope, one period and one cap, matching one `BetaSpendLimit`.